After asking the Claude API to drop old file contents from a long code review session, a developer building a pull request bot notices cache write charges at certain points in the run. He uses prompt caching and suspects a bug.

The charges are expected. He enabled tool result clearing, the `clear_tool_uses_20250919` strategy of context editing (beta, header `context-management-2025-06-27`), which swaps the oldest tool results for placeholder text. Whenever this strategy clears content, the cached prompt prefixes are invalidated, and each clearing brings cache write costs.

The loss doesn't carry forward to every call. Once the new prefix has been cached, later requests can reuse it. His practical step is to make each clearing remove enough tokens to justify the invalidation, which he does by adding the `clear_at_least` parameter to the edit, for example `"clear_at_least": {"type": "input_tokens", "value": 5000}`.